`ZoomMtg` and `ZoomMtgEmbedded.createClient()` are the entry points for the two views of the Zoom Meeting SDK for Web. `ZoomMtg` is the global singleton object of Client View, which uses a callback-style API and takes over the full page. `ZoomMtgEmbedded.createClient()` returns the client instance for Component View, whose API is based on Promises and whose interface can be embedded in any container.

```javascript
// Component View: an instance
const client = ZoomMtgEmbedded.createClient();
```